A ticketing vendor's token handler parses JSON and rejects anything without a client secret, so every sign-in attempt from Claude Managed Agents fails. Workload authorization grants (short-lived JWTs identifying an agent; beta, available by request) arrive as a form-encoded POST with no client ID or secret. Line breaks are added here for readability:

```http
POST /token HTTP/1.1
Host: auth.example.com
Content-Type: application/x-www-form-urlencoded

grant_type=urn%3Aietf%3Aparams%3Aoauth%3Agrant-type%3Ajwt-bearer
&assertion=eyJhbGciOiJFUzI1NiIs...
&resource=https%3A%2F%2Fmcp.example.com%2Fmcp
&scope=tickets%3Aread
```

Decoded, `grant_type` is `urn:ietf:params:oauth:grant-type:jwt-bearer`. The grant itself travels in `assertion`. The `resource` value comes from the vendor's protected resource metadata. Anthropic may leave out `scope`, so the handler must cope with its absence. The vendor should parse form data and drop the client-credential requirement for this grant type.